**Code review question: with `eager_input_streaming: true`, who checks Claude's tool arguments, and at what point?**

The TypeScript SDK (`@anthropic-ai/sdk`) parses a tool input once its content block closes. What follows in the beta tool runner depends on how bad the input is.

If the JSON parses and the tool was defined with `betaZodTool`, the runner validates it against the Zod schema. Input that fails, such as a missing or mistyped field, never reaches `run()`.

If the JSON cannot be parsed at all, the `for await` iteration rejects, so the loop belongs inside a `try`/`catch`.

Two caveats apply. A JSON-Schema tool made with `betaTool()` is not validated at runtime, so validate inside `run`. And a truncated input can still satisfy the Zod schema, so check each turn's `stop_reason` as well.